`toolrunner.NewBetaToolFromJSONSchema` builds a tool for the Claude API Go SDK's beta tool runner from a name, a description and a typed handler. To gate the tool on approval, the handler checks first and acts second. `approved` and `sendEmail` are application functions.

```go
type SendEmailInput struct {
    To string `json:"to" jsonschema:"required"`
}

sendEmailTool, err := toolrunner.NewBetaToolFromJSONSchema("send_email", "Send an email",
    func(ctx context.Context, input SendEmailInput) (anthropic.BetaToolResultBlockParamContentUnion, error) {
        if !approved(input.To) {
            return anthropic.BetaToolResultBlockParamContentUnion{}, fmt.Errorf("denied by the user: %s", input.To)
        }
        if err := sendEmail(input.To); err != nil {
            return anthropic.BetaToolResultBlockParamContentUnion{}, err
        }
        return anthropic.BetaToolResultBlockParamContentUnion{
            OfText: &anthropic.BetaTextBlockParam{Text: "sent to " + input.To},
        }, nil
    },
)
```